### Token usage of the latest API response, not of the whole session

The counts `input_tokens`, `output_tokens`, `cache_creation_input_tokens` and `cache_read_input_tokens` that the TypeScript Agent SDK's `getContextUsage()` returns describe only the most recent API response. Treating them as the session's cumulative usage would be a mistake. They are grouped in the response's `apiUsage` field, which can also be `null`, so code should check for that before reading them.

```typescript
// q is the Query object that query() returned
const { apiUsage } = await q.getContextUsage();
console.log(apiUsage?.cache_read_input_tokens);
```